The Messages API is the only Claude Platform API that offers fallback credit. This beta (`fallback-credit-2026-07-01`) returns a token with a refusal so that a retry on another model avoids paying to cache the conversation twice. Managed Agents falls outside it. An application built on Managed Agents can't redeem a fallback credit token and has to handle the refused turn in the way Claude Platform's guidance on refusals and fallback describes.